Ravi's Claude Code mod assumes that settings always come back as an object to edit. Once a teammate's mod began refusing some requests, his code started building results out of nothing.

In a `settings.read` hook, `next(e)` calls the following handler and resolves to one of two shapes. `{ value }` carries the merged settings, or one source's settings when `e.source` is set; if a hook running after Ravi's returned its own `{ value }`, he gets that one instead. `{ deny }` means a later hook refused the request. It has no `value`, and he should return it unchanged.

```javascript
on('settings.read', async ($, e, next) => {
  const read = await next(e)
  if (!read.value) return read
  return { value: { ...read.value, spinnerTipsEnabled: false } }
})
```

On a Team or Enterprise login or managed machine, the built-in guard can skip this hook in a mod he installs or loads with `--plugin-dir`.